**Reference Briefing: Tools and Boundaries of the Revealed Connector for Claude**

**What it is.** Revealed is, in the words of its Claude marketplace listing, "an always-on account intelligence layer for commercial teams selling into healthcare and life sciences." The listing's tagline is "Always-on sales intelligence for healthcare." The connector is the piece that brings Revealed's data into Claude.

**Tools.** The connector exposes 14 tools. Grouped by the shape of their names, five begin with `get_`:

- `get_account`
- `get_account_brief`
- `get_company_signal`
- `get_company_signals_by_tag`
- `get_person`

Four begin with `list_`:

- `list_accounts`
- `list_people`
- `list_personas`
- `list_tracked_signals`

The remaining five are:

- `mcp_status`
- `plan_usage`
- `recent_changes`
- `recommended_actions`
- `top_actions`

**Direction of data.** Account and signal data flow from Revealed into Claude and not the other way. Being read-only, the connector never writes back to Revealed. The user's CRM, email, and calendar are outside its reach as well: the connector never touches any of the three.

**Prerequisite.** A Revealed account is required to use the connector.

**Scope.** Access extends to the user's own Revealed workspace and the user's own account book. The data that the connector brings into Claude comes from within that boundary.

Taken together, these points describe a connector that reads from a single system, Revealed, within the limits of one user's workspace and account book, and that makes no changes either to Revealed or to the user's CRM, email, or calendar.